If you want to know what Anthropic retains from the Claude calls your application makes through Microsoft Foundry, ask your Microsoft seller or your Anthropic account team; either one is a valid contact. Frame the question around a particular Azure subscription. The subscription is the unit at which Anthropic configures retention settings for Foundry calls, so an organization with several subscriptions has settings to ask about for each of them.